One shared thinking configuration across several Claude models can fail on only some of them. If the configuration asks for adaptive thinking and a model offers nothing but the deprecated extended thinking, there are two ways forward. You can route the traffic to a model with adaptive thinking, or give the current model extended thinking as a stopgap until you switch. The Claude API signals this mismatch with status 400 and the message `adaptive thinking is not supported on this model`.